# Briefing: four things the litigation-legal /chronology skill does not do

**Subject.** The /chronology skill belongs to the litigation-legal plugin in Anthropic's GitHub repository anthropics/claude-for-legal. It builds a timeline of dated events from a matter's documents, and it states four limits on that work.

**It does not resolve contradictions.** Two documents may disagree about when an event happened. The skill instructs Claude to put both entries in the timeline with a flag. Choosing between them is counsel's call, and it may take a witness interview or further discovery.

**It does not invent events.** An event qualifies for the chronology only if it appears in the documents, or is captured as a fact in `matter.md` (the file that holds the matter's theory and key facts) or in the plugin configuration. Anything else is left out, although the chronology's "Gaps" section might call it out as missing.

**It does not guarantee completeness.** The quality of the timeline is bounded by its sources. The skill's example is an eDiscovery production still in progress with only 20% landed: the chronology reflects that fraction, and Claude is told to name the limitation.

**It does not decide privilege status for the user.** Two mechanisms touch privilege, and neither is a determination. The Step 0 gate forces the user to choose a privilege posture for the build. The per-entry `priv` flag captures a first-pass classification of each entry. Actual privilege determinations belong to counsel, and `[SME VERIFY]` flags mark where counsel's judgment is needed.